The AppFolio Realm-X connector, according to its Claude marketplace listing, supports both analysis and automation. On the analysis side, users can have Claude go deep into data analysis and produce reports and presentations. On the automation side, they can have Claude build complex workflows and trigger them, and those workflows run in AppFolio.